One event in a dispute can show up in several documents, and some document stores may be unreachable when a timeline is built. Duplicates are handled by merging them into one entry that retains its list of sources, while anything unreachable is noted under Gaps. Dated events are drawn from whatever is readable, searched in this sequence: user-provided paths from the current session, the default matter folder, then the sources declared in the plugin's `CLAUDE.md`. This procedure belongs to `/chronology`, a skill in the litigation-legal plugin of Anthropic's anthropics/claude-for-legal repository.